**Letting Anthropic host the agent**

With the Claude Agent SDK, the agent runs in a process that you operate. If you would prefer that Anthropic host it and that you configure it through the Claude API, the product is Managed Agents. There a hosted harness runs the agent loop, while each session uses a cloud sandbox that Anthropic manages or a self-hosted sandbox on infrastructure you own. Access is available three ways: the REST API, the `ant` CLI, or the SDK for your language.